When `ANTHROPIC_BASE_URL` points at a gateway and `inference.provider` is `anthropic`, a self-hosted Claude Managed Agents server might not get the model list, because the gateway might not serve it. The server uses that list to find models newer than its release, so such a model can go unfound. A model entry in the server's settings lets the model be used without the list. Set the entry's `effort_default`, and restart your servers after the change.